**Failed runs don't count, surely? The single dynamic workflow run on our upgraded self-hosted Claude Managed Agents deployment errored out, and I'd like to redeploy 0.18.0.**

They count. Releases 0.18.0 and earlier refuse the database once any agent has started a dynamic workflow run, whether it succeeded or failed. A second event has the same effect: all of your servers having the `skills.store` setting at the same time, even if you removed it afterward.

Once either has happened, a redeploy of those releases won't work, because redeploying depends on the old release accepting the migrated database. Your way back to 0.18.0 or earlier is to restore the database backup, and that loses everything written since the backup started.